**Two sessions update the same memory**

Picture two self-hosted sessions, each in its own sandbox, sharing a memory store with `access: "read_write"` in Claude Managed Agents (beta). Both agents edit the same memory. Session A syncs first, so its text becomes the store's version. When session B's worker syncs, it finds the memory altered on both sides and replaces B's file with the store's copy, discarding B's edit without telling the agent. This is the conflict case where the memory changed in both the store and the sandbox.